**Softr connector: applications**

With the Softr connector, Claude can build applications in a user's workspace in Softr, an AI app builder. Claude can generate an app on top of the user's data, then add pages and blocks and arrange them. It can also configure sign-up and login, set user groups and page permissions, and manage the app's users.